**Four wrong turns when researching Claude Sonnet 5.5, with corrections**

*Wrong turn 1: searching the Claude Platform release notes for safety results.* The safety evaluations for Claude Sonnet 5.5 are in its system card, a document at https://www.anthropic.com/document/claude-sonnet-5-5-system-card. The same document covers the deployment decisions for the model, so one link serves both questions.

*Wrong turn 2: opening the system card to see the prompt that the Claude apps run.* The item wanted here is the system prompt, and this time the release notes are the right place. Their system-prompts area publishes it at https://platform.claude.com/docs/en/release-notes/system-prompts/claude-sonnet-5-5. The stated scope of that prompt is claude.ai and the Claude apps.

*Wrong turn 3: treating two headline numbers as the whole price.* Claude Sonnet 5.5 costs $2 per million input tokens and $10 per million output tokens at base rates. It also has separate figures for cache writes ($2.50 for the 5-minute kind, $4 for the 1-hour kind), cache reads ($0.10) and Batch API requests (50% off input and output). The complete list for Claude models is the Pricing page, https://platform.claude.com/docs/en/about-claude/pricing. The price of a cache read varies from model to model.

*Wrong turn 4: hunting for a deprecation page devoted to Sonnet.* The Model deprecations page on Claude Platform reports lifecycle status for every Claude model, whichever family it belongs to. Claude Sonnet 5.5 is among them, with the status Active (legacy), and so are current models such as Claude Opus 5.6 and Claude Sonnet 5.6. A team running several models can review all of them in one visit to https://platform.claude.com/docs/en/about-claude/model-deprecations.